**Q: If I restart my notebook and call `load_data` again, am I paying Claude to contextualize every chunk a second time? I figured it always reruns.**

It does not always rerun. `ContextualVectorDB.load_data`, from the Python code in the Claude Cookbook guide "Enhancing RAG with Contextual Retrieval" (September 13, 2024), makes two checks first:

```python
if self.embeddings and self.metadata:
    print("Vector database is already loaded. Skipping data loading.")
    return
if os.path.exists(self.db_path):
    print("Loading vector database from disk.")
    self.load_db()
    return
```

`self.db_path` is `./data/{name}/contextual_vector_db.pkl`, where `name` is the value given to the constructor. If embeddings and metadata are in memory, it skips the work. If the file exists, it loads from disk. Only otherwise does it contextualize all chunks, embed them and save the database. Neither check looks at `dataset`, so a changed dataset under the same `name` still loads the saved file.